With a Developer API key freshly copied from the Claude Console, the next job is handing that secret to the tools that call Claude. The Claude SDK and the CLI collect it on their own from the environment, provided it sits under the variable name they expect. That name is `ANTHROPIC_API_KEY`. A bash user would run the following, with the real key between the quotes, and it applies to the shell session in use:

```bash
export ANTHROPIC_API_KEY="sk-ant-..."
```